A Ruby project opened in Claude Code may contain files ending in `.rb`, `.erb`, `.rake`, `.ru` or `.gemspec`. All five of those extensions are named as supported by one plugin in Anthropic's claude-plugins-official GitHub repository. That plugin is ruby-lsp, a Ruby language server offering code intelligence and analysis.